Grader selection in an eval follows one guideline from Claude Academy's Introduction to Evals course: use code for every field it can check exactly, and give the LLM judge, a second model that checks answers, only what is left. In the course's example for Meridian, a fictional consultancy, `project_id` and `schedule_status` are graded by code with an exact match. The status can only be `on_track`, `at_risk` or `delayed`. The `top_risk` field holds a sentence and goes to the judge, because one risk can be worded in many ways.